One hour is the span between the `iat` and `exp` values of each token that the Zoom plugin's Node.js transcription proxy sends to Zoom Scribe, and `iat` itself is placed 30 seconds before the present Unix time. Tokens are not reused across requests: a fresh JSON Web Token is made whenever a caller hits the route. The function responsible is `generateJWT()` in the Fast Mode Node Example, which computes `Math.round(Date.now() / 1000) - 30` for `iat` and `iat + 60 * 60` for `exp`.

```js
app.post('/transcribe', upload.single('file'), async (req, res) => {
  const token = generateJWT();
```